**The Research Desk's filing-analysis rubric**

`research-desk/prompts/analyze_rubric.md` is the outcome rubric of the Research Desk, a Claude Managed Agents workshop in Anthropic's GitHub repository anthropics/cwc-workshops. The workshop, which is unmaintained sample code, builds an equity research desk that dispatches one filing analyst agent per ticker, and this file is what each analyst is graded against. Its title is "Rubric: filing analysis for {ticker}". It opens with the instruction "Grade each criterion independently against the deliverables." Five criteria follow: scorecard delivered, numbers are grounded, risk work is comparative, memory note written, and honest uncertainty.